A Ruby event-planning app routes its Claude calls through a partner's proxy that accepts only `X-Api-Key`. The developer plans to stamp that header on every outgoing request, but this could attach the key to a request that was redirected elsewhere.

The Anthropic Ruby SDK for Claude API version `2026-10-21` sends the key as `Authorization: Bearer <key>`. A middleware, here a lambda that takes the request and the next step, moves the key back only where it was present:

```ruby
send_x_api_key = lambda do |req, nxt|
  next nxt.call(req) unless req.headers["authorization"] == "Bearer #{api_key}"
  nxt.call(req.with(headers: {**req.headers.except("authorization"), "x-api-key" => api_key}))
end

client = Anthropic::Client.new(api_key: api_key, middleware: send_x_api_key)
```

The lambda's first line leaves a request alone when it doesn't carry the key, such as one redirected to another origin, where the SDK drops `Authorization`. The second line swaps the headers.